Reading the `retry-after` header from a failed Claude API call needs a guard, because some failures have no response to read from. In the Anthropic TypeScript SDK, the headers are on the caught `Anthropic.APIError` as `headers`, next to the response status in `status`, and both are `undefined` when the request got no response. The `?.` operator in the expression below keeps the lookup from throwing in that case.

```typescript
const retryAfter = err.headers?.get("retry-after");
```